Claude Console has a page called Rate limits (https://platform.claude.com/spending/rate-limits) that serves two purposes for users of Claude's web search tool. It displays the web search rate limit that applies to the organization, and it is the starting point for raising that limit, which is done by contacting sales from the page. The figure is relevant to Message Batches API jobs, where web search requests are throttled for each organization.